**How to brief Claude Cowork for an analysis task**

Write the opening prompt for a Claude Cowork analysis the way you would brief a capable colleague: give the outcome and the sources, then let Claude run.

1. **Lead with the goal.** Say what comparison you are making and why, for example a growth comparison for a board meeting.
2. **Name the sources.** Tell Claude which folder of documents to read and which website to use, such as FRED for economic data.
3. **Bound the data.** A range like Q1 through Q4 2025 tells Claude exactly which periods belong in the analysis.
4. **State the deliverable and its destination.** Say what you want made and where Claude should save it.
5. **Decide whether you want to see the approach first.** If you do, add a line asking Claude to share its plan and wait for your OK. Put this request in the prompt itself.

A brief that follows these steps:

```
I need to show the board how our growth compares to the broader economy.
Pull revenue from our Q1-Q4 2025 board decks. Use Claude in Chrome to
open FRED and get GDP growth and inflation for the same quarters.
Make a comparison chart and a summary, and save both to my desktop folder.
Share your plan first and wait for my OK.
```

After you send the prompt, Claude may come back with questions, for instance about what to focus on or how to structure the output. Answer them, because your replies help it produce a more finished result. Claude then lists its steps and marks each one done as it works.

When the task finishes, look in your working folder. Claude Cowork saves charts, summaries and slide decks there directly, so there is nothing to download from the chat.